Developers who want to see Claude operate a desktop before writing their own infrastructure can begin from code that already includes every needed component. Anthropic publishes that code as a starting point for Claude's computer use tool, and nothing obliges a team to stay on it, since building an environment tailored to your own needs is the alternative. The starter project is the reference implementation, found in the `computer-use-demo` directory of the `anthropics/claude-quickstarts` repository on GitHub (`github.com/anthropics/claude-quickstarts/tree/main/computer-use-demo`).